Twice now, the maintainer of a hiking-trail conditions agent has waited for a deployment to finish, seen an error, and found nothing left to read about the cause. The trouble is timing. In a Kubernetes redeploy of self-hosted Claude Managed Agents, a failed migration's log disappears, so it has to be read while Helm is still waiting. That takes two terminals.

The second terminal deploys the old server chart:

```bash
helm upgrade cma-server kubernetes/server/chart --namespace cma-server -f cma-server-values.yaml --wait
```

Meanwhile the first, where `$server` holds the server Deployment's name, fetches the log:

```bash
kubectl -n cma-server logs job/$server-migrate
```

The number after `binary:` should be the old release's. Seeing the new release's number means running the log command again. Missing the log entirely means repeating the `helm upgrade`.